The compatibility list for the Claude API's advisor tool (beta), in which an executor model consults an advisor model, attaches short descriptions to five models:

- Claude Fable 5.2 and Claude Mythos 5.2 are for demanding reasoning and long-horizon agentic work.
- Claude Opus 5.6 is for long-running agentic coding and knowledge work.
- Claude Sonnet 5.6 is the best combination of speed and intelligence.
- Claude Haiku 5.5 is for high-volume, latency-sensitive tasks such as classification, extraction and routing.